**`tool_choice` of `any` or `tool`: how big is the added system prompt per Claude model?**

With at least one tool in the request, the Claude API's automatic tool use system prompt has these sizes for `any` or `tool`:

| Tokens | Claude models |
| --- | --- |
| 315 | Opus 4.1, Opus 4, Sonnet 4 |
| 406 | Opus 5, Haiku 5.5 |
| 410 | Opus 4.8 |
| 474 | Sonnet 5 |
| 588 | Opus 4.5, Sonnet 4.5, Haiku 4.5 |
| 589 | Opus 4.6, Sonnet 4.6 |
| 804 | Opus 4.7 |

No `any`/`tool` figure is listed for Claude Opus 5.6, Opus 5.5, Sonnet 5.6 or Sonnet 5.5. Opus 4.1, Opus 4, Sonnet 4.5 and Sonnet 4 are retired except on certain cloud platforms.